**Claude in Chrome under ZDR: allowed or not?**

Partly. The Claude in Chrome browser extension is not available in Claude Code when your Claude for Enterprise organization has Zero Data Retention (ZDR), the arrangement in which Anthropic doesn't store Claude Code prompts and responses apart from legal and misuse exceptions. Outside Claude Code, members can still use the extension wherever the organization allows it. Being allowed is different from being covered, though. The extension is not covered by ZDR, so using it outside Claude Code falls under standard data retention policies.